"Please cancel my order" is a request that a customer service agent built on Claude can carry out for the customer. The same agent can find that customer's information and pull up the details of the order. Its replies then draw on live data, so the service is more efficient and more personal. The capability behind all three operations is tool use.